Creating a record for each end customer and sending its ID on Claude API requests does not, on its own, alter what you pay or how billing works. These records are Claude Platform user profiles, which let Anthropic separate one customer's requests from the rest. There is one arrangement in which a profile also says which customer to bill, and that arrangement is Linked billing.